Couples rearrange tables for an hour in a wedding seating planner, and each of Claude's replies leaves its reasoning in the conversation. The developer would like only the latest reasoning to remain in the prompt and has started writing a loop to strip out the rest.

The Claude API can do the stripping itself. Thinking block clearing is a context editing strategy, currently in beta, for conversations that carry `thinking` blocks from earlier turns. The Python SDK turns it on like this:

```python
response = client.beta.messages.create(
    model="claude-opus-5-6",
    max_tokens=16000,
    messages=[{"role": "user", "content": "Move the cousins to table four."}],
    betas=["context-management-2025-06-27"],
    context_management={
        "edits": [
            {
                "type": "clear_thinking_20251015",
                "keep": {"type": "thinking_turns", "value": 2},
            }
        ]
    },
)
```

The call goes through `client.beta.messages.create`, and `betas` carries the header that enables the feature. A `keep` value of 2 retains thinking for the last two assistant turns, counting the one in progress. Clearing invalidates the prompt cache at the point where it occurs.